A fintech team's CI runner signs in to Google Cloud through Claude Code's in-app Workforce Identity sign-in. Marta, who owns the runner, keeps logging in by hand, and the cloud sign-in keeps lapsing although the organization sign-in is still valid.

Claude Code renews in-app Workforce Identity or Entra ID sign-in with a refresh token. If the identity provider returns none, for example because **Omit offline_access** is on, the in-app sign-in ends when its token expires.

For a scheduled or CI job in this position, the fix is to give the job's computer its own credential. Marta sets that credential in managed settings on the runner, and those managed settings must also name her organization. Without the organization's ID, the computer ignores the Enterprise Admin Console completely.